**`claude_project_id` in report rows**

`claude_project_id` holds a row's project ID in Usage and Cost Analytics API reports, where reporting by project is in beta. It is `null` on every row unless the request groups by it. Both the field's name and its empty value vary by SDK language.

| Language | Difference from `claude_project_id` and `null` |
| --- | --- |
| Python | empty value `None` |
| Ruby | empty value `nil` |
| Java | `claudeProjectId`, empty value `Optional.empty()` |
| PHP | `claudeProjectID` |
| C# | `ClaudeProjectID` |
| Go | `ClaudeProjectID`, empty value `""` |